# Design note: where a Claude Code group configuration stops applying

On an Enterprise plan without HIPAA enabled, Claude Code server-managed settings can be split into group configurations, one per group of members, plus a catch-all for members who match none. Admins who use these to limit models or direct API traffic should know which surfaces each setting reaches.

**Local sessions.** A group's model limits hold in local Claude Code sessions.

**Cloud sessions.** These don't follow the group's limits. They are held to an `availableModels` list chosen as follows:

| Catch-all state | List that limits cloud sessions |
| :- | :- |
| Set, with `availableModels` | The catch-all's list |
| Set, without `availableModels` | None; that list doesn't limit members in cloud sessions |
| Not set | The organization-wide configuration's list, even after the switch to group-based mode |

An organization that wants to restrict models in cloud sessions and has a catch-all must therefore put `availableModels` in the catch-all. A list placed only in group configurations won't do it.

**Cowork.** On Enterprise plans, claude.ai doesn't apply an `availableModels` list from server-managed settings to Cowork. This is true in organization-wide mode and in group-based mode alike, so changing modes has no effect on it.

**Other tools that call the API.** A group configuration can set where API requests go, but that setting governs Claude Code alone. Any other tool that a member uses to call the API is unaffected by it.